Code review of a Claude API tool-use loop turns up a function that rebuilds `tools` in a different order on each request. The developer may have come because the cache seemed ineffective, or because they already suspected that earlier turns were being modified. The starting complaint makes no difference to the next step. Once something is found editing, trimming or reordering earlier messages, `system` or `tools` between calls, the subcommand to turn to is `/claude-api preserved-thinking-migration`. A loop that leaves all three untouched gives no reason to offer it.